**Q: Where is Claude supposed to get the numbers for a comps sheet, and which calculations does it start with?**

In the data-gathering step of its workflow, the comps-analysis skill in Anthropic's financial-services repository says to pull from S&P Kensho MCP, FactSet MCP or Daloopa MCP if they are available. These are data connectors that use MCP, the Model Context Protocol. Otherwise, the data comes from Bloomberg or SEC. Raw numbers are entered in blue, and where they came from is documented in the spreadsheet's notes section. The formula step that follows starts with simple ratios such as margins, progresses to multiples such as EV/Revenue (enterprise value divided by revenue), and adds cross-checks such as whether the margins make sense.